An operations engineer connects her agent to several MCP (Model Context Protocol) servers. One morning a server fails to connect, and her status page can show only that something is wrong. She has been digging through logs to learn more.

The Claude Agent SDK for TypeScript reports on these servers with the `McpServerStatus` type. Version 0.2.0, released on 2026-01-07, added an `error` field to `McpServerStatus` for failed MCP server connections. On 0.2.0 or later, she reads `error` from the failed server's status and displays it beside the server on her page.

A later release, 0.2.21, extended the same type with `config`, `scope` and `tools` fields and a `disabled` status, and added the `reconnectMcpServer()` and `toggleMcpServer()` methods for managing connections.